now-sdk is a skill included in the ServiceNow SDK plugin for Claude. The skill's description says when it should be used. One condition is that the user mentions fluent, ServiceNow, or the now-sdk. Another is that the user prompts for edits within a fluent application. The description joins these two conditions with "OR", so either one is enough.